`waypoints/decision.json` is the final decision record written by the Decision & Notification subskill of Anthropic's Prior Authorization Review Skill. At the top level it holds `request_id`, `decision_date` and four objects: `decision`, `rationale`, `audit` and `notification`. The `rationale` object has the fields `summary`, `supporting_facts` and `policy_basis`, while `notification` has `letter_file` and `sent_date`. Those two objects take this shape:

```json
  "rationale": {
    "summary": "...",
    "supporting_facts": ["...", "..."],
    "policy_basis": "..."
  },
```

```json
  "notification": {
    "letter_file": "outputs/notification_letter.txt",
    "sent_date": "..."
  }
```